**Can I choose Claude's model in Slack on a Max plan?**

*I pay for Max, so I assumed I'd get every feature, including picking the model Claude uses in Slack. Where's the option?*

Max doesn't include it. Choosing the model in Slack is a feature of Claude Tag, and Claude Tag is offered on Team and Enterprise plans. None of the individual plans have it, meaning Free, Pro, Max, and Ultra, and it isn't available for third-party deployments either. If you do use Claude Tag through a Team or Enterprise organization, keep in mind that you can't necessarily request any model you like: the set of models you can ask for depends on your organization.